**Helpful for debugging, risky for logs**

Whatever Claude returned as JSON can reappear in error text in a Java application that uses structured outputs. If that JSON might hold sensitive information, there are two precautions: don't log it directly, or redact the sensitive details from the message. The Claude Java SDK includes the response on purpose, to help diagnose the failure. This applies to conversion errors, which occur while the SDK is converting a JSON response into an instance of the schema class.